Three symptoms in an eval of a Claude agent point to a single cause. A case's score is altered by what a different case did, the agent finds clues that a previous run left around, and reordering the cases changes the results. Each can arise when files, rows, cached results or similar leftovers survive from one trial into the next. The name for that cause is state shared between trials.